**Checks to make before sending text to an idle session**

An idle session in Claude Managed Agents (beta) doesn't always take new input. If it stopped because it hit its budget, lift or increase that budget before writing to the agent. If it stopped because tool calls need your client's answers, supply those answers first, unless the session has async tools, which can let it take the message with calls still open. Skipping either step gets a 400 for your `user.message`. The stop reasons to look for are `budget_reached` and `requires_action`.